**New here. What do I send to make Claude Opus 5 or Claude Haiku 5.5 answer without reasoning first?**

Both models take `disabled` as the `thinking.type` value on the Messages API. They accept it only when effort is `high` or lower, so keep effort within that range. The response then holds only text and tool calls, and the model doesn't think at any point in the turn.

Here is a Python SDK request for Claude Haiku 5.5:

```python
client = anthropic.Anthropic()

response = client.messages.create(
    model="claude-haiku-5-5",
    max_tokens=1024,
    thinking={"type": "disabled"},
    messages=[{"role": "user", "content": "Name the capital of France."}],
)
```

For Claude Opus 5, change the model to `claude-opus-5`.